After a busy holiday season, a seller of handmade candles asks for a customer feedback report covering a stretch with many payment disputes. Partway through, PayPal returns a rate-limit error, meaning it is refusing further requests for now.

The gotchas file of the review-reputation skill in Anthropic's Small Business plugin says PayPal's disputes API throttles aggressively on date windows with many disputes. Retrying three times automatically with no feedback leaves the user watching a spinner for 30+ seconds before an error. On the first rate-limit error, the skill tells Claude to skip PayPal and add this line to the report's Sources section:

```
PayPal: rate-limited — not included
```

Claude then continues with the remaining connectors and mentions that the seller can try again with a narrower date window.